**Q: Is an Agent Skill just a saved prompt that I have to tell Claude to load each time?**

It's more than a prompt, and you don't have to invoke it by hand. On Claude Platform, an Agent Skill is a reusable package made up of instructions, metadata and, optionally, scripts. A skill with no scripts is still a skill.

Claude uses a skill automatically when it's relevant to the task. Imagine a skill that captures how your team writes release notes. When a request involves release notes, Claude can apply that package without the user naming it. Relevance to the task at hand is what brings the skill into play.